Several teams share the Google Cloud project that Yusuf, an engineering manager, looks after. Before letting anyone try Claude Gateway there, he asks two things: could the deployment overwrite permissions other teams rely on, and could removing it switch off services they use?

The Claude Gateway Terraform (Cloud Run) example in the anthropics/claude-code repository addresses both through its guard rails, which are tuned so that accidental deletion is hard while greenfield teardown stays easy.

For permissions, its IAM uses non-authoritative `_member` resources, so other project or secret bindings are never clobbered. For services, the APIs carry this setting:

```hcl
disable_on_destroy = false
```

With it, tearing down the config never disables APIs. Yusuf also sees the other two guard rails: `deletion_protection`, default `true`, on Cloud SQL and Cloud Run, and `deletion_policy = ABANDON` on the Private Services Access peering.